Neither Zero Data Retention nor a HIPAA BAA is available for Anthropic's hosted agent harness, since that harness is built to be stateful: a session holds conversation history and sandbox state. What a user does have is the ability to delete sessions and files whenever they choose. The product with this ineligibility is Claude Managed Agents.